**Monitoring customer usage under linked billing**

Linked billing is a beta feature of Claude Platform in which a customer links its Claude Console organization to a platform's app through OAuth. The platform runs Claude for the customer, and Anthropic bills the customer directly for requests marked as customer-paid. Each paying customer organization is represented on the platform's side by one user profile, and usage is monitored per profile.

A platform has two ways to watch a linked customer's usage. The first is visual: on the User profiles page in the Claude Console, selecting a customer shows that customer's usage. The spend figure there belongs to the platform, and it counts only what the platform paid on the customer's behalf.

The second way is programmatic. The Usage and Cost Analytics API, also in beta, can group its results by `user_profile_id`, which separates them by customer. Its usage endpoint reports tokens. Its cost endpoint reports money in two fields that answer different questions:

| Field | Meaning | When the customer pays |
|---|---|---|
| `amount` | The platform's cost before credits | 0 |
| `list_amount` | The cost at list price, whoever pays | Still the list-price cost |

The zero in `amount` for a customer-paid request is expected, because the platform owes nothing for that request. `list_amount` lets the platform see the size of the work at list price even when it did not pay for it.

Neither field reveals the customer's bill. A platform sees each customer's usage and what that usage costs the platform, but it never sees what the customer actually pays Anthropic.